**Credentials and 404 errors for the data controls API**

The data controls API, in beta, updates the key and bucket settings on an end customer's user profile for Enterprise Frontier Safeguards (EFS) on Claude Models on Google Cloud (Google managed). Its calls take the access token of a user or a service account that has the admin role in the platform's Anthropic organization. If the calls return a 404 error, the platform should ask its account team.